Between June 1 and June 8, 2026, changes to who can reach Anthropic's human support team have no effect on routing for a Claude Enterprise organization, and a notice in organization settings marks them as pending. That window exists because the Support contacts setting was scheduled to appear on June 1, 2026, ahead of the date when the feature takes effect.